An interactive terminal is a requirement of `ant beta:sessions connect`, and only `--web` lifts it. The command therefore suits a person working at a shell who wants to follow and steer a Claude Managed Agents session. Scripts should rely on two other subcommands of Anthropic's `ant` CLI: `ant beta:sessions:events stream` to follow the session's events and `ant beta:sessions:events send` to message it. The stream should be opened before the send, as it delivers only events emitted after it opens.